**Q: We launch one container per session for self-hosted Claude Managed Agents. What's the pattern for inputs and outputs?**

It takes three steps when the sandbox is a container that you start for each session:

1. Stage the session's files in a directory.
2. Mount that directory as the container's working directory, which is where the agent keeps its files.
3. Collect the files after the container exits.

The mount is your channel for files, since no API serves the working directory in self-hosted Claude Managed Agents. If a session needs three reports as input, for example, stage those three in the session's directory before mounting it. Schedule the collection step for after the container exits.